**A history filter that breaks a Claude agent**

Consider code that trims an assistant message before returning a tool result to the Claude API. If it rewrites, shuffles, or removes part of a run of reasoning blocks, the request fails with a 400 error. If it removes every reasoning block, the request may go through, but Claude (for example Claude Opus 5.6) no longer has the reasoning that led to the call. A subtler mistake is a filter that recognizes only the type `thinking`: it leaves the turn incomplete and can also draw a 400 error, because it discards `redacted_thinking`.